"% of current bill" is the unit for a Claude API cost lever's savings ceiling (the most it could save) when the data consists of app-side `usage` logs, or only a bill total that the user reported. Dollars may appear solely as a parenthetical, in the form "(~ $Y at your reported $X/mo)". The percentage is the claim being made, and the dollar amount is the user's own arithmetic.